**30-day retention and prompt sharing on cloud upstreams**

A minimum of 30 days of data retention is the default requirement for Covered Models, such as Claude Fable and Mythos models, on Amazon Bedrock and on Google Cloud's Agent Platform. A second condition concerns Agent Platform: certain Claude models there need the sharing of prompts and responses with Anthropic switched on. Operators meet these conditions when they choose either platform as an upstream, the destination for model requests, behind a Claude apps gateway serving Claude Code.